**Q: I'm new to Claude Code and a bit nervous about letting it touch my repo. Is there a way to have it check with me before it changes anything?**

Use Manual mode, one of Claude Code's permission modes. In Manual mode, Claude Code starts with read-only permissions. When it needs to edit a file, run tests or execute a command, it asks you first. At each prompt you decide whether to approve that action once or allow it from then on. You won't be asked about everything, though: a built-in set of read-only commands, such as `ls`, `cat` and `git status`, runs without a prompt. Keep in mind that interactive terminal and VS Code sessions start in auto mode by default, not Manual mode, unless settings change that.